**Two reviewers deny the same tool call**

One reviewer denies a tool call on self-hosted Claude Managed Agents, which closes it, and a second reviewer denies it again a moment later. Since version 0.20.0, the second client may see no idle event in response. The same holds for a repeated approval or a result sent for a closed call. A client in that position should move on without waiting for `session.status_idle`.